**Getting a skill version's content in Rust**

Fetching the content of a skill version with the Anthropic Rust SDK goes through the beta client, since `client.skills().versions()`, the non-beta counterpart, does not include a download method. The content is returned as a `ByteStream` from `GET /v1/skills/{skill_id}/versions/{version}/content`. That request is made by `download`, which accepts `VersionDownloadParams` and is called on `client.beta().skills().versions()`.

```rust
// version is a VersionDownloadParams
client
    .beta()
    .skills()
    .versions()
    .download(version)
    .await
```